Daniela builds automation for a marketing agency. One handler in her code receives JSON from several administrative calls and has to tell them apart. So far she has guessed by counting fields, and she wants a dependable way to recognize the reply that means a person was taken out of a workspace.

The reply from the Claude API's Delete Workspace Member endpoint (`DELETE /v1/organizations/workspaces/{workspace_id}/members/{user_id}`) carries a `type` field for that purpose. It states the deleted object type, and for workspace members its value is always `"workspace_member_deleted"`:

```json
{
  "type": "workspace_member_deleted",
  "user_id": "user_01WxYzAbCdEfGhJkMnPqRsTu",
  "workspace_id": "wrkspc_01AbCdEfGhJkLmNpQrStUvWx"
}
```

Since the value never varies with the user or the workspace, Daniela can compare `type` against that exact string and route the response to her removal branch.